Archiving in Code changed for third-party (3P) deployments in Claude Desktop v19.9903.0 (2026-12-10). After a session's pull request merges, archiving done by Auto-archive or by Claude deletes the untracked files in the session's worktree in more cases than before. To keep such files, commit them or move them out of the worktree.